**`plugins().versions()`: create, retrieve and list (Anthropic Rust SDK, beta)**

`client.beta().organization().plugins().versions()` handles the versions of an organization plugin in the Anthropic Rust SDK. Its `create(VersionCreateParams)` sends `POST /v1/organizations/plugins/{plugin_id}/versions`, and its `retrieve(VersionRetrieveParams)` sends `GET /v1/organizations/plugins/{plugin_id}/versions/{version}`. Each of those two returns a `BetaPluginVersion` when awaited. The `list(VersionListParams)` method calls `GET /v1/organizations/plugins/{plugin_id}/versions` and returns `Page<BetaPluginVersion>`. These methods belong to the SDK's beta namespace.

```rust
// params: VersionCreateParams; returns BetaPluginVersion
client.beta().organization().plugins().versions().create(params).await
```